**Tool runs fine in Claude Code, no UI shows. Why?**

Claude Code doesn't render MCP App UI. It calls the tool as text, so a missing UI there says nothing about whether your server is set up correctly. An MCP App is interactive UI that an MCP server provides for display inside a Claude conversation, and drawing it takes a host that supports MCP Apps, such as the Claude desktop app.

To check the server side, use `curl` to confirm that `tools/list` shows the tool's `_meta` pointing at a `ui://` resource and that `resources/read` returns the HTML. To see it drawn, give the server a public HTTPS URL and add it as a custom connector, adding authentication before you host it for other people.